`mcp.allowed_hostnames` in the self-hosted Claude Managed Agents settings file must cover three things for workload authorization grants (beta, per-agent OAuth tokens): the host and port of the MCP server, of the authorization server, and of its token endpoint. Keep your other entries when you add these.

```yaml
mcp:
  allowed_hostnames:
    # Keep your other entries here
    - mcp.example.com:443
    # The issuer URL and the token endpoint share this host
    - login.example.com:443
```